Priya maintains a logistics backend. In one request, she has Claude Code rename fields with a shell script, hand a migration to a subagent, and edit several files directly. She wants a security check that sees all three kinds of change.

The security-guidance plugin for Claude Code provides one. A turn is one round in which she sends a message and Claude works and replies. After each turn, the plugin computes a git diff of everything that changed in the working tree, whether through edit tools, Bash commands, or subagents. It sends that diff to a separate security-focused Claude review, which covers up to 30 changed files per turn and fires at most three times in a row before yielding back to her. Outside a git repository, it skips silently.

She installs it at the Claude Code prompt:

```text
/plugin install security-guidance@claude-plugins-official
```